Claude Opus 4.6 fast mode was deprecated on May 28, 2026. Fast mode is the option for significantly faster output token generation at premium pricing, and its removal for Claude Opus 4.6 was set for approximately 30 days after launch. Anthropic named two migration targets: fast mode for Claude Opus 4.8 and fast mode for Claude Opus 4.7.